**`beta_tool` and schemas derived from signatures**

`beta_tool` is the Anthropic Python SDK helper that prepares a plain function for the tool runner, the beta feature that executes Claude's tool loop. It is imported from the top-level `anthropic` package and applied as a decorator. The helper derives the tool's input schema, the description of the arguments Claude passes, from the function signature. Schema and implementation therefore sit in one place.

```python
from anthropic import beta_tool

@beta_tool
def list_calendar_events(date: str) -> str:
    ...
```